**An edited helper file that raised no alarm**

A helper script used by an eval gets rewritten between two rounds of `/claude-api hillclimb` on a Claude-powered app, yet the next run starts normally. This happens when the script was never added to `_state.json.harness_paths`. Besides the files on that list, the scaffold's runner hashes only itself and a lockfile next to it or in the directory where it is launched. The same blind spot applies to `node_modules/` and to interpreter and SDK versions. The hash check is called the harness-integrity gate, and it serves purely as a change detector.